Noor keeps API keys in a `secrets` folder inside her mobile app's repository and wants Claude Code to stay out of it. She uses Code Mode, the experimental feature in which Claude writes JavaScript that makes tool calls, and that code can by default search files with the `Grep` and `Glob` tools. Her first idea is a path rule on each search tool.

The right rule for a path is a `Read` deny rule, written in place of a `Grep` or `Glob` path rule:

```json
{
  "permissions": {
    "deny": ["Read(./secrets/**)"]
  }
}
```

Before relying on it, Noor checks what `Read` rules cover in Claude Code, so she knows which kinds of access to the folder the rule stops.